# Claude Code's read access to the AWS files on an SSH host

Claude Code runs as the connecting user on the host during a Claude Desktop SSH remote session on Amazon Bedrock. It must be able to read the AWS files that hold the named profile, the `config` and `credentials` files. When security software keeps Claude Code out of `~/.aws`, the administrator should agree with the security team on either an exception or another folder. This applies to host-profile sign-in, available in Claude Desktop 7.37095.0 or later with Linux or macOS hosts.